**Q: How could I have an agent's research brief checked automatically, citations included, and rewritten until it's good enough?**

On Claude Managed Agents, the feature for this is Outcomes, and `CMA_verify_with_outcome_grader.ipynb` in the anthropics/claude-cookbooks repository builds a grade-and-revise loop with it. A writer drafts a cited research brief. A stateless grader then fetches every URL and checks every quote against a rubric. The grader's feedback drives revisions until the brief passes.

The API pieces that the notebook covers are `user.define_outcome` and the `span.outcome_evaluation_*` events. It also teaches how to write a rubric that the grader can act on.